# Welcome letter: getting a contractor connected to Claude

Hi Tomás,

Before your first day, here is how to get access for calling Claude from your code.

Start by confirming the route. Our reporting project talks to the Claude API directly, so the Claude Console instructions below apply. If you get moved to a project that uses Claude through a cloud platform, ignore them and follow that platform's authentication steps. Also be aware that some authentication methods on Claude Platform need no key whatsoever, so ask your lead whether you need one.

Assuming you do, you want a Developer API key, which is a secret that lets code call Claude. Your role has to allow key creation, so check that first. Then:

1. Sign in at platform.claude.com, or create an account if you have none.
2. Go to `platform.claude.com/keys/api-keys`.
3. Click **Create key**, give the key a name, and fill in **Expires** (how long it lasts), **Linked account** (who it acts as) and **Scope** (the workspace it works in).
4. Copy the key and store it safely, because the Console shows the whole value only once.

Take care with **Expires** in step 3. The Console won't let you alter it later, so think about your contract's end date and any likely extension before you choose.

If **Create key** is disabled or you can't find it, write to me. Either your role might not include the permission, or an organization admin might have switched key creation off, and I can find out which.

See you Monday,
Hana